**Reading the model and service tier after a mid-stream fallback**

*I've always taken the model and usage metadata from `message_start`. Does that hold with the Claude API's server-side fallback beta?*

It stops holding for the model once a refusal lands partway through the stream, because `message_start` then names the requested model. Get the answering model from one of two places: `to.model` on the last `fallback` block (the block marking a switch of model), or the `fallback_message` entry of `usage.iterations` in the final `message_delta`.

Three usage fields do still originate in `message_start`: `usage.service_tier`, `usage.inference_geo` and `usage.speed`. They describe the attempt that opened the stream. After a mid-stream handover, that is the requested model's attempt, so don't record those values as properties of the fallback model's work.